A platform administrator, Tunde, sees model changes in his team's Claude Code logs that nobody remembers asking for. He wants to separate deliberate changes from the ones the tool made itself.

The `source` field of a `PostModelSwitch` hook answers this. That hook is a handler that runs after the session's model changes, in Claude Code v2.1.251 or later. Requested switches carry `"command"`, `"picker"` or `"sdk"`. Two more values cover the other cases:

- `"auto"`: an automatic fallback or another change Claude Code made on its own. `requested_model` is `null`.
- `"resume"`: the model restored when someone resumes a session. `requested_model` holds the saved model setting that Claude Code restored.

Tunde's script should check `source` and not rely on a `null` alone, since `requested_model` is also `null` when a request asked for the default model.